**Q: Deployed the riv2025-long-horizon-coding-agent-demo stack by hand. Container dies, no logs after handler init. Ideas?**

Check the role name given to CDK. The archived demo's CLAUDE.md says the parameter `agentCoreRoleName` must match the container's execution role, which is `claude-code-agentcore-role` and not the `AmazonBedrockAgentCoreSDKRuntime-*` role.

With the wrong name, the Secrets Manager, SSM and CloudWatch policies attach to the wrong role, and the container silently crashes with no logs after handler init. The parameter is passed as `cdk deploy -c agentCoreRoleName=...`, and the value needs to be `claude-code-agentcore-role`. The Makefile's `deploy-infra` target passes the correct defaults automatically:

```bash
make deploy-infra
```